**Q: `"error"` vs `"drop_block"` for preserved thinking. Difference?**

Both are values of `prefix_mismatch_behavior` in the Claude API. The field decides what happens when a replayed thinking block no longer matches the conversation that produced it, on models with preserved thinking such as Claude Fable 5.2 and Claude Haiku 5.5.

`"error"` fails the request loudly. Pick it when your integration never rewrites earlier content on purpose, so that a mismatch can only mean a bug.

`"drop_block"` degrades instead: the reasoning after the edit point is lost, and the request is still served. It works as a stopgap, for instance while a known history edit is still unfixed.